Take a Java build that declares `com.anthropic:anthropic-java` plus `anthropic-java-mcp` and wants Claude API version `2026-10-21`. Both entries go to 3.0.0 in one upgrade, because the companion's 3.0.0 release is the one paired with SDK 3.0.0. The rule is identical for `anthropic-java-foundry`, `anthropic-java-google-cloud`, `anthropic-java-aws`, `anthropic-java-vertex` and `anthropic-java-bedrock`. One exception involves Amazon Bedrock: `2026-10-21` is unavailable there for Claude 4.6 or lower models, so calls to them keep their existing SDK version.